**"That's too expensive": what can change in the eval?**

After seeing the estimate for a full eval of a Claude app, a budget owner may say no. Three adjustments are available in response. The grading can move to a cheaper judge model. The run can make heavier use of caching. Or the inputs can be reduced to the cases that actually tell variants apart, known as the discriminating cases. Together these are the cost levers for an eval run.